Matching a federation rule on a token's subject suits issuers whose subject format never varies. GitHub Actions writes its subject in more than one format, so Claude API rules for it can match on `claims` instead. For a consistent issuer, write a value covering your organization or project plus the branch or environment, and remember that only an exact, full-subject match passes when the value doesn't end in `*`. The Workload Identity Federation field for this is `subject_prefix`.